**Memo: what our forecast can assume about fallback credit**

Our cost forecast needs a line for refusals that are retried on another Claude model. Fallback credit (Claude Platform beta, header `fallback-credit-2026-07-01`) lets such a retry redeem a token from the refusal, so that tokens the refused request read from cache are billed as cache reads rather than writes.

**Reference figure.** Anthropic's pricing example, in USD, has Claude Opus 5.5 refusing a request after 100,000 tokens were read from its cache. The retry goes to Claude Opus 4.8, where the prompt has the same count. Those tokens cost $0.05 with the token (cache reads at $0.50 per million) and $0.625 without it (5-minute cache writes at $6.25 per million), a gap of $0.575. The cache read price differs by model, so a retry on another fallback model needs that model's rates.

**Models in scope.** The beta lists `claude-fable-5-2`, `claude-mythos-5-2`, `claude-fable-5-1`, `claude-mythos-5-1`, `claude-fable-5`, `claude-opus-5-6`, `claude-opus-5-5`, `claude-opus-5`, `claude-sonnet-5-6` and `claude-sonnet-5-5`.

**Platforms in scope.** Availability covers Microsoft Foundry, the Claude API, Claude Platform on AWS, both Amazon Bedrock entries (Amazon Bedrock and Amazon Bedrock (bedrock-runtime)), and Claude Models on Google Cloud in its Anthropic managed and Google managed forms. The status is beta on each one, and the forecast should label the savings that way.

**Caveat for engineering.** Amazon Bedrock and Claude Models on Google Cloud (Google managed) have no workspaces. There, the token is tied to the identity of the caller.